**Troubleshooting: missing or empty fields on `claude_insights_report_triggered`**

*Applies to:* the Compliance API activity feed, `GET /v1/compliance/activities`. The activity records that an organization admin or a delegate (a member allowed to run reports on a limited scope) triggered a Smart Report, an aggregate analysis of the organization's usage.

**`resolved_population` has no value.** There are two documented causes. The report covered the whole organization, or the event was recorded before the field existed. When present, the number is the count of accounts that the directory listed under the selected groups or attribute values at trigger time.

**`scope_kind` has no value.** The field is optional and is not set on events that predate it. A set value is `"attribute"`, `"groups"`, `"whole_organization"` or `"unspecified"`.

**`scim_group_ids` is empty.** This array holds the directory groups the report was scoped to, and it is empty for a whole-organization report. Check the attribute fields as well before deciding what the scope was.

**`scope_attribute` is unset and `scope_attribute_values` is empty.** The report was not attribute-scoped. On an attribute-scoped report, the first field is "department" or "cost_center" and the second holds the chosen values as customer directory text.

**`requester_account_id` or `admission_arm` is absent.** Both are optional, and each is unset on events recorded before it was introduced. On newer events, `requester_account_id` gives the triggering member (for example "user_01HX..."), while `admission_arm` is `"admin"`, `"delegate"` or `"unspecified"`.

**`"share_recipient"` never appears.** That value is not among the `admission_arm` options for this activity. It belongs to the viewing activities, such as `claude_insights_report_viewed`.